A fitness-coaching service deletes a customer's stored credentials whenever any connection call is refused, then asks that customer to reconnect. One kind of refusal makes this cleanup needless.

In Claude Platform OAuth (a Beta Service), `unauthorized_client` means the app isn't set up for the request it sent. When the pushed authorization request (PAR) endpoint or the token endpoint returns it, no authorization code is used up and no refresh token is revoked. The coaching service should exclude this error from its deletion rule, since the error itself leaves the refresh token intact. If it occurs on a refresh, follow the refresh-failure procedure.

The revocation endpoint, `https://auth.claude.com/v1/oauth/revoke`, which ends connections and tokens, can return the same error with the same meaning. There, the step to take is contacting Anthropic support, or your Anthropic account team if you have one.